**Signing out of Claude Code doesn't end every session upstream**

A contractor is leaving Joy's architecture firm, where developers use Claude Code in the terminal under Enterprise Admin Console settings and sign in to Microsoft from inside Claude Code. Joy asks him to run this and assumes that his access is closed:

```
claude auth logout
```

The command deletes the in-app sign-in (Google, Workforce Identity, or Entra ID) from the computer. What it revokes differs by provider. In-app Google sign-in is also revoked at Google. Nothing is revoked at the organization's identity provider or at Microsoft.

For a stored refresh token to stop working, an administrator revokes the developer's sessions at the identity provider or in Microsoft Entra ID. Since the firm uses in-app Entra ID sign-in, Joy finishes by revoking the contractor's sessions in Microsoft Entra ID.